# Troubleshooting design-space-explore in Autodesk Fusion

The `design-space-explore` skill in Anthropic's Claude for Manufacturing plugin builds variants of an existing Fusion model through a live connector. Its documented failure modes call for different responses: some stop the work, one prompts a warning, and some are normal parts of a run.

| Symptom | What the skill says about it | Response |
|---|---|---|
| Fusion is not open, or the customer uses Fusion's web client | The connector cannot work at all, as there is no server-side fetch path | Say that variants cannot be generated and name what is needed: Fusion desktop with the document open |
| The base model is not properly parametric | This is the most likely real-world blocker | Detect and report it before generating anything |
| The model has external references or in-context relationships | Variant generation can break them | Detect them and warn before generating |
| Geometry nobody asked for appears, or read-only calls fail with "cannot modify" | The connector is replaying an earlier script | Stop and ask the user to restart Fusion |
| Geometry fails to regenerate at a range extreme | This is expected | Report it for that variant and do not abort the batch |
| The run takes a long time | CAD operations are slow | Treat generation as a long-running batch and report progress |

A parametric model is one built from driving dimensions, so that changing a value such as `wall_thickness` regenerates the geometry. The first three rows concern conditions to catch before any variant exists. Two later rows are easy to confuse: a single regeneration failure leaves the batch running, while a replayed script means Claude is told to halt. For the replay case the skill points to `reference/cad-adapter.md`.